A community radio volunteer automates playlist cleanup with Claude. For convenience, he starts the shell as root on the same computer that plays the live broadcast.

Both choices conflict with how the Claude API's bash tool (`bash_20250124`) should be deployed. Claude doesn't execute commands itself; the application runs whatever Claude requests in a bash session it keeps alive. That session should live in an isolated environment, such as a container or a virtual machine, and run as the least-privileged user that can do the work.

For the station, this means a container holding the playlist files and an account with only the rights needed to edit them. Command validation doesn't replace this step. A simple allowlist check is a tripwire for obvious mistakes and misses an operator glued to a word, as in `cat data.txt|grep x`. Isolation is the real control.